The `claude.ai Claude Docs` entry in Claude Code's `/mcp` list is Claude Docs, which Claude uses to write documents that other people will read and edit. Claude Docs is not a Claude Code command. It arrives in the session as a claude.ai connector, and `/mcp` shows it under that name when the connector is connected.

```text
/mcp
```